**Q: Install command for Claude in PHP?**

The Anthropic SDK for PHP, the library for calling the Claude API from PHP applications, is installed with Composer:

```sh
composer require "anthropic-ai/sdk:^1.25.0"
```

Here `anthropic-ai/sdk` is the package name on Packagist and `^1.25.0` is the version constraint. Two requirements apply. Your project has to run PHP 8.1.0 or later, and it needs an HTTP client that implements PSR-18. If you don't already have such a client installed, add Guzzle with `composer require guzzlehttp/guzzle`. After that you can create an `Anthropic\Client` and start sending messages.